**Every output parses, yet some solve the wrong problem**

Hana tests a Claude API prompt that writes regular expressions for her support team's ticket filters. Her automated check compiles each pattern, and every one passes. Then she notices that a pattern requested for order numbers matches dates instead. It compiles without errors and is still useless.

Her check is a code grader: code that tests Format (only the requested code type, with no explanation) and Valid Syntax (the output parses). It does not judge Task Following, meaning whether the response directly addresses what was asked and is accurate. In an evaluation of code-generating prompts, Task Following is evaluated by the model grader, a model that scores the response. Hana keeps her code grader for format and syntax and adds a model grader for Task Following. Together the two graders provide a comprehensive evaluation, covering technical correctness as well as whether the pattern answers the request.